Catching up on recent activity in several Slack channels at once is the job of a command in the partner-built Slack plugin, which is kept in the anthropics/knowledge-work-plugins repository on GitHub. The user names the channels, and Claude returns one digest that covers them together, channel by channel. That command is called `channel-digest`, and its instructions are written in `partner-built/slack/commands/channel-digest.md`.